A construction firm needs Claude to reach its equipment-rental vendor, but a wildcard block that someone added long ago stops the secret from being saved. The Claude Tag API (beta, Claude Enterprise organizations only) returns `credential_host_restricted` with status `400`, meaning that a domain entry, or network rule, blocks the host.

An unneeded host can simply be dropped. This one is needed, so the developer does the following:

1. List the Bundles and read each one's domain entries.
2. Find a block entry matching the host. Entries that require approval show up as block entries too.
3. Confirm that lifting the block is safe everywhere that entry's Bundle applies.
4. Update the entry to name only the hosts that must remain blocked, replacing the wildcard that covers the vendor. If no hosts remain, delete the entry.

Should the API refuse that change, the developer makes it in claude.ai.